**Size-based chunking**

Size-based chunking divides a document into chunks of roughly equal character or word count for a RAG (Retrieval Augmented Generation) pipeline. The Claude Academy course "Claude with Amazon Bedrock" calls it the most straightforward approach: it is easy to implement and works reliably across different document types. It has three clear downsides:

- Words get cut off mid-sentence.
- Chunks lose important context from the surrounding text.
- Related content might be split across multiple chunks.